# The Parts of a Claude Cowork Plugin

Claude Cowork has a base set of abilities before anything is added to it. It can read the user's files, run code in a sandbox, browse the web, and connect to a growing list of apps through MCP connectors. Plugins extend this base. A plugin is one installable package, built around a specific job, that bundles three kinds of component: skills, subagents, and connectors. A given plugin can include any combination of the three.

**Skills** are step-by-step playbooks. Claude loads a skill automatically when a task matches it. Anthropic's Claude Cowork product guide illustrates the idea with a "contract review" skill, which might tell Claude which clauses to flag, what the team's standard fallback positions are, and how the redline should be formatted.

**Subagents** are assistants purpose-built for specific kinds of work. Every subagent runs in a context window of its own, and each has a custom system prompt, specific tool access, and independent permissions.

**Connectors** are the MCP integrations on which the plugin depends. Examples include Salesforce, Asana, Slack, and internal tools. Because they come bundled with the plugin, the user does not have to hunt for them.

The three parts answer different questions about a job. A skill records the steps to follow, a subagent supplies a separate assistant for a specialized kind of work, and a connector links Claude Cowork to an app the plugin relies on.